A model migration, in the context of the `/claude-api hillclimb` flow, means moving an app to a newer Claude model and tuning its prompts for that model. Hill-climbing is the cycle of running a fixed eval, reading failures, changing the app and running again. When migration is the reason for the cycle, the changes proposed in each round have to take two things about the new model into account: its breaking changes and its behavioral shifts.